# Adjusting a Claude Code setup on Google Cloud after the first login

On Claude Models on Google Cloud (Google managed), Claude Code sends its requests through a Google Cloud project, and Google Cloud bills them as Agent Platform usage. Agent Platform was formerly called Vertex AI, and Claude Code's command names and labels still carry that name. The choices made at first login aren't final.

The choice with a direct effect on the bill is the model pin, which fixes the model that Claude Code uses. With no primary model pinned, Claude Code uses `claude-opus-5-5` as its primary model and the user pays the Opus rate. Per token, Claude Opus models are priced higher than Claude Sonnet models. A user who skipped pinning during the first login is therefore on the Opus rate until a pin is set.

One command handles such revisions:

```
/setup-vertex
```

It reopens the login wizard, where four things can be changed: model pins, project, region and credentials.

A change of region needs a follow-up check, because a model can be absent from a location. Some Claude models exist only on `global` or on multi-region locations like `eu` and `us`, with no offering in specific regions. After moving to another region, verify that the models you rely on are available there.

Quota problems are handled outside the wizard. When Claude Code runs into a quota issue on Agent Platform, go to the Cloud Console, where you can inspect the current quotas or ask for a quota increase.